Organization commands are the part of the `ant` CLI that manages a Claude organization through the Admin API. They require the latest version of `ant`. Run them in a shell that has been signed in with the `org:admin` scope, which is open to people with the admin role. The command below, for instance, returns the members of your organization. Organization webhooks fall outside this setup, as they call for a sign-in of their own that differs from the usual admin one.

```bash
ant organization:users list
```